While building a request template in an HTTP client, Amara, a QA engineer at an insurance software firm, reaches a dated value, `2026-10-21`. She can't tell whether it goes among the JSON fields or above them. Her target is Claude on Microsoft Foundry.

That date is the Claude API version, meaning the version of the API that the caller wants to use. For the Claude Messages API on Microsoft Foundry, Anthropic's example request carries it as an HTTP header named `anthropic-version`, next to the header that declares the body as JSON:

```bash
-H 'Content-Type: application/json' \
-H 'anthropic-version: 2026-10-21'
```

So Amara adds both to the headers tab of her template. The JSON body holds fields such as `max_tokens`, `messages` and `model`, and in the Foundry example it has no version field.